# Briefing: The Visual Style of Anthropic's Strip Profile Skill

**Subject.** The fsi-strip-profile skill belongs to the investment-banking plugin in the anthropics/financial-services GitHub repository. It instructs Claude on making strip profiles, the compact company profiles found in pitch books. This briefing covers the look of the four-quadrant first page.

**Reference file.** For layout inspiration, the skill directs Claude to `examples/Nike_Strip_Profile_Example.pptx`. The colors are to be adapted to the brand of whichever company is being profiled.

**Required accent.** A slim bar in the brand color must sit to the left of each quadrant header. In PptxGenJS it is a rectangle 0.08 inches wide and 0.25 inches tall:

```javascript
slide.addShape(pptx.shapes.RECTANGLE, {
  x: 0.3, y: 0.6, w: 0.08, h: 0.25,
  fill: { color: 'E31937' }  // Use company brand color
});
```

The matching header, set in 14pt bold, starts at x=0.45.

**Other visual elements.** A thin horizontal line divides the top quadrants from the bottom ones. The company logo goes in the top-right corner if it is available. Tables carry subtle gridlines in light gray, #CCCCCC.

**What stays plain.** The background is white only, and boxes, fills and shading are ruled out. Quadrants are all equally sized and aligned.

**Text conventions.** Arial is the default typeface, and the user or brand guidelines can override it. Quadrant titles use Title Case instead of ALL CAPS. Each bullet leads with a key term in bold, as in the skill's example "**Market Position:** Leading global manufacturer...".